The breakdown-diagnosis skill in Claude for Manufacturing has Claude read the photos technicians take for three kinds of information. The first is physical condition: visible damage, leaks, scoring, discolouration and wear patterns. The second is part numbers on the failed component, which shorten the repair. The third is display readings and fault codes on the machine's own panel. The governing instruction is: "Describe what is visible. Never assert a diagnosis from an unclear image."